**What does the investigation-memo skill in Anthropic's employment-legal plugin actually do?**

It writes the privileged memo for an investigation. `/employment-legal:investigation-memo` is one of the skills in the Employment Counsel plugin (`employment-legal`), which lives in Anthropic's claude-for-legal repository on GitHub. The skill works from the investigation log and has two jobs: it drafts the first cut of the memo from that log, or it updates a draft that already exists when new data has been added.

The plugin's README describes every output of the plugin as a draft for attorney review and not a legal conclusion. That applies to this memo too: the plugin does the drafting, and a lawyer reviews, verifies and decides.